An investor relations officer notices that a draft preview attributes a very polished sentence to a chief financial officer, smoother than anything she remembers from the call. She asks whether the wording may have been tidied.

Under the Verbatim Quote Rule of the `earnings-preview-single` skill, it must not be. The skill belongs to the S&P Global plugin in Anthropic's `anthropics/financial-services` repository. Management quotes in `<blockquote>` tags have to be copied word for word from the transcript, including filler words and sentence fragments. Paraphrasing, rearranging, combining sentences from different parts of the transcript and cleaning up quotes are all forbidden, so that each blockquote can be verified against the transcript.

If the exact phrase cannot be found, the skill says not to present it as a direct quote. It calls for a paraphrase in narrative voice without blockquote formatting, such as "Management noted that data center demand remains significant".